`defer_loading: true` makes it safe to append a tool to the Claude API `tools` array in the middle of a conversation. On models with preserved thinking, such as Claude Fable 5.2, the API compares a prefix of the request (system prompt, tools, earlier messages) with what each thinking signature recorded. A deferred tool that nothing has referenced yet lies outside that compared prefix, so its arrival causes no mismatch. A regular, non-deferred tool has no such exemption and must never be appended mid-conversation.